Marta runs a small internal tools team and wants Claude to work with files on her laptop and a few company systems. Her first plan was to rent a server, host a connector on it and point Claude at that address, but the setup looked larger than the problem.

A desktop extension fits better. Desktop extensions are installable packages that run Model Context Protocol (MCP) servers, the programs that connect Claude to tools and data, locally on the user's own machine. Once installed in Claude Desktop, an extension gives Claude secure access to local resources, internal systems and personal tools. Because the MCP server runs on Marta's laptop, she avoids the complexity of remote infrastructure. She needs Claude Desktop and the extension package, and the server she planned to rent drops out of the design.